The SEP number of a Model Context Protocol (MCP) Specification Enhancement Proposal is its pull request number. For PR #1850, the author renames the file to `seps/1850-<slug>.md`, updates the header, and runs this command, or the `check:seps` CI job fails:

```bash
npm run generate:seps
```

The pull request is retitled `sep(SEP-1850): <description>`. A follow-up commit is enough, with no amend or force-push. Later pull requests about the same SEP keep `SEP-1850` as their scope and link to it in the description.